**Q: "Inner loop" in the 4D Framework. Which Ds, and what's it for?**

Description and Discernment. In the 4D Framework for AI Fluency, taught in Claude Academy's AI Fluency for Builders course, these two competencies form the inner loop, which guides your daily interactions with AI.

Description is communicating clearly what you need and how you want AI to approach it. Discernment is evaluating what AI returns before you act on it. Asking an AI to draft a function and then checking the draft before using it is the inner loop at work. The other two competencies, Delegation and Diligence, make up the outer loop, which deals with bigger decisions about when and how to use AI.